**Our data sharing is GLBA-covered, so it's exempt from the CCPA. That means it's lawful, right?**

Not according to the use-case-triage skill in Anthropic's claude-for-legal privacy-legal plugin. The skill explains that an activity "exempt" from the CCPA under § 1798.145(e) because GLBA covers it remains subject to GLBA's own restrictions, for example § 6802(a)-(c) on sharing nonpublic personal information (NPI). In the skill's words, "the CCPA exemption does not make the activity lawful; it just moves the governing framework to GLBA." The question that remains after the exemption is whether the sharing satisfies GLBA. Like all of the plugin's output, the triage result is a draft for attorney review, not a legal conclusion.